A Claude response can hold a text block ahead of a tool request, so the Claude Cookbook's Python recipe for Wolfram Alpha (April 3, 2024) searches the content list by block type instead of assuming a position. The block it finds supplies the tool's name, its input and an ID through `tool_use.name`, `tool_use.input` and `tool_use.id`. This search runs only after the response's `stop_reason` has come back as `"tool_use"`.

```python
if message.stop_reason == "tool_use":
    tool_use = next(
        block for block in message.content if block.type == "tool_use"
    )
    print(tool_use.name, tool_use.input, tool_use.id)
```